# Decision Guide: Which C# Client Class for Claude?

The official Anthropic C# SDK offers a general client and four platform clients. Picking among them also settles which namespace a file imports and whether another NuGet package is needed.

**Calling the Claude API without a platform client.** Use `AnthropicClient`. It comes from the root namespace, which also carries the SDK's top-level options:

```csharp
using Anthropic;
```

**Going through a platform.** Each platform client is distributed as a separate NuGet package and has a namespace of its own:

| Namespace | Client class |
|---|---|
| `Anthropic.Bedrock` | `AnthropicBedrockMantleClient` |
| `Anthropic.Vertex` | `AnthropicVertexClient` |
| `Anthropic.Foundry` | `AnthropicFoundryClient` |
| `Anthropic.Aws` | `AnthropicAwsClient` |

Two names are easy to confuse. The Bedrock class has `Mantle` in its name, and it's a different class from `AnthropicAwsClient`, which lives in `Anthropic.Aws`. When one of these four classes can't be found, check that the matching package is installed and that its namespace is imported.

**Working in a Microsoft.Extensions.AI codebase.** The C# SDK supports integration with `IChatClient`, an interface from that library, and the integration includes function invocation. The SDK also supports tool use through the Messages API and Managed Agents in beta.

**Locating error types.** Exception classes are kept apart from the client namespaces. `AnthropicApiException`, `AnthropicRateLimitException` and `Anthropic5xxException`, among others, are imported from `Anthropic.Exceptions`.